On a Docker Compose host, the private key of an MCP tunnel's certificate authority (CA) or server certificate can sit on disk in the install's directory. After a compromise in Claude Enterprise, those stored credentials are deleted, with an evidence copy set aside first if your security team needs one. The target is `data/`, and you give its full path so that a same-named directory elsewhere is untouched: `sudo rm -r /path/to/mcp-tunnel/data`.